**The simulator takes up half my Claude Code Desktop window. If I hide it, does Claude lose the device?**

No. Claude can still use the simulated device whether you minimize the iOS Simulator pane or close it. Minimizing keeps the device in view at a small size. Closing the pane, either full-size or minimized, leaves the device attached and running, with one exception: it can shut down if it goes unused long enough. To see the device again after closing, reopen the pane by selecting **iOS Simulator** in the session's title bar or side panel. The pane is in public beta on macOS.